**Contributing to an open-source project through Claude Managed Agents. Since the repo is public, I figure I can skip the GitHub token entirely, right?**

Only if the work never has to leave the sandbox. In Claude Managed Agents (beta), a public repository mounted with no `authorization_token` clones normally, and the agent is free to commit inside that clone. Pushing is the exception: `git push` fails when no token was supplied.

This Python resource covers reading and local commits:

```python
resources=[
    {
        "type": "github_repository",
        "url": "https://github.com/org/repo",
    },
]
```

When the agent needs to send its commits back to GitHub, add `"authorization_token": "ghp_your_github_token"` to that same resource, since that token is what both cloning and pushing use.